An administrator who has been asked to bring Claude Cowork to an organization needs planning help, training material for colleagues, and references on governance. Claude Academy puts these in one place for rollout teams, under the title "Set up and govern Cowork." From there, the team can work through a setup checklist, build champion and enablement programs, and open the related Help Center articles and guides.